**An empty struct that switches async tools on**

Enabling async tools for a new Claude Managed Agents session in Go is done by selecting the enabled variant of a union and giving it a pointer to an empty struct. The choice is made in the same call that names the agent and the environment. In the Anthropic Go SDK's beta API, the variant is `OfEnabled`, and the union is assigned to `AsyncTools` in `anthropic.BetaSessionNewParams`.

```go
session, err := client.Beta.Sessions.New(ctx, anthropic.BetaSessionNewParams{
    Agent:         anthropic.BetaSessionNewParamsAgentUnion{OfString: anthropic.String(agent.ID)},
    EnvironmentID: environment.ID,
    AsyncTools: anthropic.BetaManagedAgentsSessionAsyncToolsParamsUnion{
        OfEnabled: &anthropic.BetaManagedAgentsSessionAsyncToolsEnabledParams{},
    },
})
```